`defending-code-reference-harness` is the repository for trying Anthropic's vulnerability find-and-fix loop. After cloning it, a user runs this command in Claude Code:

```
/quickstart
```

The command walks through an interactive workflow on a demo target, going from threat modeling to scanning to triage. Also included in the repository are an autonomous harness and a `/customize` skill, which updates the harness for the user's own environment.